Creating one, listing the existing ones, archiving one, and managing who is a member of it: each of these actions can be carried out via API on Claude Platform. The resource that they all act on is the workspace. For the requests involved, consult the Workspaces page at `https://platform.claude.com/docs/en/manage-claude/workspaces.md`, one of the organization management topics.